Five organization developers are assigned to a Claude Platform workspace that was just created for a search project, and none of them is in it yet. Organization users and developers enter a workspace only when an admin adds them. For each person, the admin opens the Claude Console Members page at `platform.claude.com/settings/members`, chooses the workspace, the member and a workspace role (Workspace Developer, for example), and confirms. Both the opening button and the confirming button are labeled **Add to workspace**.